**Q: So I've got Claude labeling support tickets through the Python SDK, and I really don't want to write fragile regexes to dig the label out of the reply. Is there a neat trick?**

Combine a tag with a stop sequence, which is a string that ends Claude's output when it is reached. The Claude Cookbook classification guide asks Claude Haiku 5.5 for the label between `<category>` tags and passes the closing tag to `client.messages.create`:

```python
response = client.messages.create(
    messages=[{"role": "user", "content": prompt}],
    stop_sequences=["</category>"],
    max_tokens=4096,
    model="claude-haiku-5-5",
)
```

Claude stops right after the label. The stop sequence trims the closing tag, so the reply looks like `<category>Label`, and your parser should not look for `</category>`. Take whatever follows `<category>`, and read only the text blocks, because a thinking block may come first.